**Weird one: a plugin version whose scan finished earlier now shows `scan_unavailable`. Should I upload it again?**

Hold off. While Plugins API scan results are unavailable, every scanned version in a response reads `scan_unavailable`, including one whose scan is `completed`. Narrow it down first:

1. Read the version again after a few minutes, and act on the result if it changed.
2. Otherwise, list the plugin's versions. Act on this version's result there if it differs.
3. If another scanned version in that list does not read `scan_unavailable`, this version's scan could not run and it needs a new scan.
4. Otherwise, results might still be unavailable. Do not upload; return to step 1.

With the `ce-plugins-2026-09-01` beta, the value uses a hyphen in place of the underscore.